Priya is building an internal form that lets her infrastructure team edit the identity providers their Anthropic organization trusts. Before sketching it, she needs the complete list of settings the form can submit.

The form will call the Claude API's Update Federation Issuer endpoint, `POST /v1/organizations/federation_issuers/{federation_issuer_id}`, which partially updates a registered external OIDC provider. It takes six body parameters, each optional and nullable:

- `check_jti`: replay protection for tokens with a `jti` claim
- `issuer_url`: the `iss` claim value to match
- `jwks`: the entire JWKS (signing key) configuration
- `jwks_polling_disabled`: only `false` is accepted, to re-enable paused polling
- `max_jwt_lifetime_seconds`: the largest allowed spread from `iat` to `exp`
- `name`: the slug identifier

The `anthropic-version` header is also optional. Requests need an OAuth access token with the `org:admin` scope, since Admin API keys are not accepted.